**Q: What did Orderful's CTO say about Claude Tag?**

Piers MacDonald, CTO of the EDI platform Orderful, spoke about speed and about the backlog. He is quoted in the Claude Tag guide for startups (November 13, 2026) on Claude Tag, which lets teams assign Claude tasks in Slack: "Something that took weeks or months before just took a Slack conversation." He added: "Light features with hard-to-prove value used to get stuck in the backlog. Now they have a way out." His comments follow Orderful's example of getting support for two document types, the 753 and 754, into production about two days after a Slack exchange.